MYOB returns customer names and the amounts they owe, but it attaches no email address or phone number. The invoice-chase skill in Anthropic's Small Business plugin therefore tells Claude to match each name to a contact in Gmail, Microsoft 365 or the CRM before drafting a reminder. When a name has no match, Claude is instructed to say so by name rather than quietly dropping that customer from the run. The skill's example wording is "three customers on the list have no email on file."